Re-arming in `cma-dispatcher` (anthropics/anthropic-cli) is what happens to a kept direct-path Sandbox after a restart, when the dispatcher holds no nonces: it writes a fresh nonce Secret and points the pod's fetch container at it. The nonce is the value a pod presents to collect its CMA work item. A pod built before the fetch container was pointed at the new Secret presents a nonce that the dispatcher does not hold, so that pod is refused.